Lena wants an agent to react to new Gmail messages through her MCP server, starting from the moment a client subscribes and without replaying the whole mailbox.

The non-normative Python example in SEP-3415, the MCP Events Extension (created 2026-10-05, status Final), shows this pattern. The `@server.event` decorator declares the event type on a check function that receives a cursor, the client's resume position.

```python
@server.event(
    name="email.received",
    description="New email arrives",
    input_schema={ ... },
    payload_schema={ ... },
)
async def check_email(context, arguments, cursor):
    if cursor is None:
        current = await gmail.history().get_current_id()
        return EventResult(events=[], cursor=current)

    history = await gmail.history().list(startHistoryId=cursor)
    events = []
    for msg in history.messages:
        if matches_arguments(arguments, msg):
            data = {"messageId": msg.id, "from": msg.sender, ...}
            events.append(Event(name="email.received", eventId=msg.id, data=data))
    return EventResult(events=events, cursor=history.historyId)
```

When `cursor is None`, the function bootstraps by returning the current position and no events. Otherwise it queries Gmail's history from the cursor, keeps the messages matching the subscription arguments, uses each message ID as `eventId`, and returns `history.historyId` as the next cursor.